The `features` map of a `UserProfileEfsProgram`, in the Claude platform's User Profiles API, is keyed by Enterprise Frontier Safeguards feature. The keys are `data_retention_exemption` (use of models that normally require data retention, without the data being retained), `cmek` (customer-managed encryption keys) and `storage` (customer-owned storage). Every feature that the caller's organization may read has a key, approved or not, and a missing key does not mean the feature is inactive. Anthropic may add features, so callers should ignore a key they do not recognize.